The admin panel of a botnet-tracking service has a button labeled "Revoke and reissue". Behind it, the code asks the Claude API for another URL that lets a customer connect their Anthropic organization.

Half of that label is wrong. The URL is a Verification Portal enrollment link for the customer's user profile. Each creation call returns a fresh link, but earlier links are not cancelled. They remain usable until their own `expires_at` time, about an hour after they were made. "Create new link" describes the button accurately.

Reissuing does solve expiry. If a link lapses before an admin or owner of the customer's Anthropic organization opens it and logs in, the portal displays **This invitation has expired** and tells them to ask the platform for another. Pressing the button then gives staff a working link to send to that customer.